A scientist has a dozen design and prediction programs installed on a GPU server, each with its own paths and commands. He asks how an AI session is supposed to know how to run them on this particular machine.

In Binder Gauntlet, the binder-design skill in Anthropic's `anthropics/life-sciences` repository, he writes a one-page file called `TOOLS.md`. It should say where the GPU work runs, how to call each tool, where the weights are and how much GPU memory each tool needs. In this workflow, Claude reads the file first and writes every tool call from it.

He starts from the template, copying it into his working folder after cloning the repository:

```bash
cp ~/life-sciences/binder-gauntlet/TOOLS.md.example TOOLS.md
```

The guide's quickstart calls it the only file he writes.